**Q: My understanding is that the cards and charts from the Sana from Workday plugin for Claude are meant to share one visual style. Have I got that right?**

That's correct. The Sana from Workday plugin includes a skill named `using-workday-design`, which its Claude marketplace listing describes as "the shared look-and-feel for rendering Workday data as a page." It is meant to be loaded whenever a Sana skill produces a visual artifact, and the examples given are a snapshot page, a card, or a chart. The trigger is visual output: when one of the plugin's skills is going to present Workday data in one of those forms, `using-workday-design` supplies the common styling.